**Why would I run `ant profile list` before an admin login? Seems like a pointless extra step.**

It tells you what to switch back to. An asterisk in the output marks the active profile, and the admin sign-in replaces it. The full start of an `ant` CLI admin session looks like this:

```bash
ant profile list
unset ANTHROPIC_API_KEY
ant auth login --profile admin --admin
export ANTHROPIC_AUTH_TOKEN=$(ant auth print-credentials \
  --profile admin --access-token)
```

Run these in a shell that you keep for administration, since they change environment variables. The profile change isn't confined to that shell, though. Signing in makes `admin` the CLI's active profile, and your other shells use it too. Until you switch back to the profile you noted, clients there that use the active profile, such as `ant`, can run as an admin.